Several contractors at an architecture firm can't get past sign-in on Claude Desktop. On their machines, the part of the operating system that handles work accounts is absent or keeps failing, and the identity administrator has been fixing laptops one at a time.

An option named `browserFallback` addresses this. It continues the sign-in in the browser when the operating system's account broker is missing or fails. Claude Desktop v19.28495.1 (2026-12-15, also covering 19.28495.0) added it to two managed settings for OIDC sign-in, `inferenceGatewayOidc` and `inferenceIdpOidc`.

The administrator adds `browserFallback` to whichever of the two settings the firm uses and makes sure that the contractors run that release or later. Their sign-in then carries on in the browser when the broker lets them down.